Before adding Claude to an existing PHP project, check the runtime version: the minimum is PHP 8.1.0, and any higher release also qualifies. With that requirement met, Composer can pull in two packages at once, the library that talks to the Claude API and an HTTP client for it to use.

```bash
composer require "anthropic-ai/sdk" "guzzlehttp/guzzle:^7"
```

The first package, `anthropic-ai/sdk`, is the Anthropic PHP SDK. The second is Guzzle, constrained to `^7`.